Claude can't search an internal knowledge base through a server that it has no route to. That is the position you are in when the knowledge base's Model Context Protocol (MCP) server is private. What's missing is a path between Claude and the server, and the feature that supplies one is called an MCP tunnel. Claude Enterprise has it available now. On Claude Platform its status is research preview, and you need to request access.